A controller at a retail group asks two things of a proposed AI analytics tool: how it avoids wrong answers, and how it knows who is asking. L'Oréal's Claude-based multi-agent system handles both, according to Anthropic's retail guide. To mitigate accuracy risks, the architecture routes specific query types to purpose-built agents, such as those for calculations, product master data or geography master data. Claude manages the overall workflow and synthesizes the results those agents return. The system queries L'Oréal's Beauty Tech Data Platform in natural language while managing user identity and access controls. Employees ask in everyday words, and the answer is assembled from specialist agents rather than produced by one step alone.